Tomasz does admin work for his sister's ceramics shop on Etsy. Before he adds a tool for managing product options, he wants to know what it contains and which server it talks to.

The marketplace listing for Variations & Personalization for Etsy, a Claude plugin, names seven included parts. One is Makebox, which connects to mcp.makebox.ai. The other six are skills, each covering one task:

- add-personalization sets up text, dropdown or photo upload fields.
- add-variations adds options such as size or colour.
- change-option-prices changes price or stock.
- check-options looks for mistakes.
- option-photos links listing photos to variations.
- plan-options plans how product choices should be set up.

Tomasz now has the address of the connection, mcp.makebox.ai, and can match the shop's chores to the six skill names.